Before bumping `com.anthropic:anthropic-java` to a new minor release, a team should know that such a release is not guaranteed to be fully backward compatible. Anthropic may ship an incompatible change there if it isn't expected to affect the vast majority of users in practice, or if it touches internals that are technically public without being intended or documented for outside use. These are the exceptions to the Anthropic Java SDK's general adherence to SemVer, the semantic versioning convention.